# Recognizing PR Steward's activity on a GitHub pull request

PR Steward is an agent in Claude Code that works on the GitHub pull requests you open, in repositories where it has been turned on. It responds to review feedback by pushing commits, and it attempts to repair failing checks and resolve merge conflicts. Its activity leaves three kinds of marks on the pull request: labels, comments and commits.

**Labels show its state.** The label `claude-pr-steward-watching` is present for as long as PR Steward watches the pull request. A second label, `claude-pr-steward-is-working`, is present only while it is working. At the end of a piece of work the second label comes off, and PR Steward goes on watching. A pull request that carries only the watching label therefore has an agent attached that is between tasks.

**Comments show its intent and results.** On github.com these come from `claude[bot]`, which is the account of the Claude GitHub App. The first one, posted when PR Steward first starts on the pull request, is headed **Claude PR Steward**. After that, each piece of work is bracketed by two progress comments, one before and one after. Claude writes the progress comments, so the wording isn't fixed and differs from one comment to the next.

**Commits carry its fixes.** A fix arrives as an ordinary commit on the pull request's own branch. Both the author field and the committer field read `Claude <noreply@anthropic.com>`.

Note that the two identities differ: look for `claude[bot]` in the conversation, and for `Claude <noreply@anthropic.com>` in the commit list.